**I assumed `claude --continue --bg` would keep going in my same session, but I ended up with a new ID. Bug?**

That is expected behavior in Claude Code. Combining `--bg`, which starts a session in the background, with `--continue` always starts a copy of the conversation under a new ID. The same applies to a bare `--resume` and to `--resume` given a name or a file path.

Continuing in place is possible on Claude Code v2.1.257 or later when you pass the full session ID to `--resume`, though even then Claude Code may start a copy and print a `note:` line explaining why. When a copy is what you want, add `--fork-session`, which starts one on purpose without the note. Agent view (`claude agents`) is in research preview.